On Claude Opus 5.6 and Claude Sonnet 5.6, a tool's input may show up in one piece at the end even though the tool has `eager_input_streaming: true`, the Claude API setting for streaming tool input without buffering. This can happen when the tool definition carries a second setting under which those models' tool input is still checked. That setting is `strict: true`, and a client that enables both should be prepared for late, all-at-once delivery.